**Reporting a vulnerability in the registry service**

A security flaw found in the MCP Registry itself, as opposed to a bad server that happens to be listed there, has its own reporting path. The MCP Registry is the Model Context Protocol (MCP) service at `https://registry.modelcontextprotocol.io`, still in preview. For such a vulnerability, open `https://github.com/modelcontextprotocol/.github/blob/main/SECURITY.md` and follow it: that file is the MCP community SECURITY.md.